**I thought Claude Code updated to a stable build by default. Is there a way to stay a bit behind the newest release?**

The default is actually the newest release: with `autoUpdatesChannel` unset, Claude Code follows `"latest"`. That setting selects the release channel used by both background auto-updates and the `claude update` command, and it has two values. `"latest"` tracks the most recent release. `"stable"` tracks a version that is typically about one week old and skips releases with major regressions, which is what you're after.

```json
{
  "autoUpdatesChannel": "stable"
}
```

Homebrew installs ignore this key; their channel depends on the cask.